A weekly report for a language-exchange café's booking bot pulls each session's history and counts events by type. The developer turned on incremental text a month ago, and the report shows no trace of it. Was the feature ever active?

The report cannot answer that. Claude Managed Agents delivers live previews as `event_start` and `event_delta` events, and these are stream-only. They are never persisted, and `GET /v1/sessions/{id}/events` never returns them. The history holds the buffered `agent.message` events instead. To count previews, the app has to tally them on the live stream connection that opted in with `event_deltas[]`.

That live counter needs one special case. Event types normally follow a `{domain}.{action}` pattern, as in `agent.message` or `session.status_idle`. The two preview types are the only exception, so grouping by the text before the dot will not classify them.